**Our platform team customized how Idira SWA builds SPIFFE IDs. What do I put in the Claude federation rule when the IDs follow our own template?**

Work out the SPIFFE ID that your custom template should produce for the workload, and create the Workload Identity Federation rule with that ID. Then verify it: decode a JWT-SVID, the short-lived token issued by Idira Secure Workload Access (SWA), where the workload runs, and read its `sub` claim. That claim holds the SPIFFE ID that SWA actually assigned, and it should be the ID your rule for the Claude API matches.